**Q: How do the client ID and redirect URI relate in a Linked billing app, and where do I find the ID again?**

Registering an OAuth app for Linked billing (beta) ties the two together. The redirect URI is the address in your product that receives the customer's browser once they approve, and it must follow Anthropic's redirect URI rules. The client ID identifies the app that owns that address.

To retrieve the ID, open the app's page in the Claude Console and copy the **Client ID** shown at the top. You can recognize it by its `clid_` prefix. It is a public value, not a credential. Your back end proves the app's identity separately, through client authentication.